A language-learning site asks Claude for practice sentences, and right now any failed call crashes the route handler. The developer wants one catch block that says something useful for each kind of failure.

With the Claude API TypeScript SDK, the call goes inside `try`, and the catch block tests the SDK's typed error classes with `instanceof`:

```typescript
import Anthropic from "@anthropic-ai/sdk";

const client = new Anthropic();

try {
  const response = await client.messages.create({
    model: "claude-opus-5-6",
    max_tokens: 16000,
    messages: [{ role: "user", content: "Write a Spanish practice sentence." }],
  });
} catch (error) {
  if (error instanceof Anthropic.BadRequestError) {
    console.error("Bad request:", error.message);
  } else if (error instanceof Anthropic.AuthenticationError) {
    console.error("Invalid API key");
  } else if (error instanceof Anthropic.RateLimitError) {
    console.error("Rate limited - retry later");
  } else if (error instanceof Anthropic.APIError) {
    console.error(`API error ${error.status}:`, error.message);
  }
}
```

The three specific classes come first because each one extends `Anthropic.APIError`. That base class sits at the end and reports its typed `status` field for the remaining API errors.